Kenji added a new feature to his company's in-meeting Zoom tool and it throws an error. When he opens the page in a regular desktop browser to investigate, the whole app crashes at startup.

Both problems trace to `config()` in the Zoom Apps SDK, as the Zoom plugin's zoom-apps-sdk skill (anthropics/knowledge-work-plugins) describes. `config()` must be called first and must list every capability the app uses; unlisted capabilities throw errors, so Kenji's new feature needs its capability added. Checking `unsupportedApis` shows compatibility with the user's Zoom client version.

The crash happens because the SDK only works inside the Zoom client, and `config()` throws outside it. The skill's pattern wraps the call with a browser fallback:

```javascript
try { await zoomSdk.config({...}); } catch { showBrowserPreview(); }
```